Letting team members choose a different AI model for each kind of task, inside a secure and flexible environment, is what TELUS means by a "choice-first" philosophy. When generative AI first reached the market, the company pursued this by building its own platform instead of just taking up public AI tools. The result, which includes Claude models developed by Anthropic in its selection, is the proprietary platform called Fuel iX.